Noor sells handmade ceramics and launches a new glaze collection on Friday. She plans a multi-photo post, a short video and a story on Instagram, and she expects the usual mix of questions and spam underneath. An old post with last season's prices also has to go.

All of this falls within what Windsor.ai for Social Media, a connector in the Claude marketplace, can change on Instagram. It publishes four kinds of posts: image, Reel, carousel and story. For comments, it can reply to them, hide them, unhide them or delete them. It can also delete published media, which takes care of the outdated price post. Noor connects her Instagram account and asks Claude for each change in turn. According to the connector's listing, Claude asks her to confirm each one before it runs.